A freelance translator, Tomasz, notices that a glossary app shows him the same approval screen each time he signs in with his Claude account, and he wonders whether something is broken.

Nothing is wrong. With Sign in with Claude, a beta feature, the user approves at every sign-in. The approval page appears before anything is shared and lists what the app requests, which can include:

- **Confirm your identity:** an ID that only this app gets, plus when and how he last logged in to Claude.
- **Share your email address:** the address and whether it's verified.
- **Share your name:** the full name on his Claude account.
- **Let (app) keep this access without you signing in again:** the app can check his current name and email address later, until he unlinks it or the access expires.

Tomasz reads the list and clicks "Authorize" if he agrees.